**Computed values in Timebase Atlas: the function body is C#, correct?**

Correct. The `calculate-properties` component of the Timebase Atlas plugin, listed on the Claude marketplace, adds calculated properties to a Timebase Atlas domain or library. It writes a function, which consists of a typed signature and a body in C#. That function is then wired to a property using a Calculated strategy in an instance map, and the component compiles. Instance maps are the `.map.json` definitions that Timebase Atlas uses to populate a domain with instances, so the link between function and property is made there.